**Decision guide: does this idle mean the work is done?**

In a Claude Managed Agents (beta) session with dynamic workflow runs, `session.status_idle` arrives for several reasons and only one means completion. A run is open from `workflow_run.created` until `workflow_run.status_ended`. After it ends, the server sends the agent an ending notice, and the agent takes a turn on it.

| The idle you received | Done? | Next step |
|---|---|---|
| `end_turn`, no run open | Yes | Stop. |
| `end_turn`, a run open | No | Keep following the run. |
| `requires_action` | No | Answer what is waiting on your client. |
| `budget_reached` | No | Handle the budget pause in your code. |
| `retries_exhausted` | No | See below. |
| Caused by your own request | Doesn't count | See below. |

**Why `end_turn` is reliable.** The session doesn't emit it until the agent has read the notice. Recheck the open runs when it comes, because the agent may have started another run in that turn. The three other stop reasons say nothing about the notice.

**`requires_action` during a run.** It is the only idle possible while a run is running, and it appears when no thread is working and one waits on your client. Otherwise the session stays `running`.

**`retries_exhausted`.** The agent gave up on an error, either before or after reading a notice. When the session goes `running` again by itself, wait for the following idle. When it doesn't, treat the turn as failed, then send a `user.message` or take each result from `workflow_run.status_ended`.

**Idles you caused, such as by an interrupt.** If a run ended since the last idle that counted, wait for the next idle; otherwise treat this one like any other. After an interrupt, count only an idle that follows your next `user.message` or `user.define_outcome`.